Nothing looks broken about the turn, but a tool that Claude Opus 5 meant to use did not execute. When thinking is disabled, check the visible reply: the call may be sitting there as ordinary text with no structured `tool_use` block emitted. The damage can extend past one turn, since an agentic loop keeps that text in its history and subsequent turns are influenced by it. The problem is occasional and is most common where tools are used heavily, as in search. It is known as the tool-calls-as-text artifact.